**You cannot access this right now** is the title of a Microsoft page that can stop sign-in to Claude for Government from Claude Desktop. It means that a Conditional Access policy blocked the sign-in. The agency's identity team resolves the block. Nothing in Claude Desktop or in the Claude for Government web portal changes the result, so administrators should send the case to that team.